Documentation for the Zoom Video SDK for Unity can be reached through two addresses: https://marketplacefront.zoom.us/sdk/custom/unity/index.html holds the API reference index, and https://developers.zoom.us/docs/video-sdk/unity/ holds the integration docs. Both links appear under the heading "Docs anchors" in a file of the partner-built Zoom plugin for Claude in anthropics/knowledge-work-plugins. That file belongs to the plugin's Video SDK skill and is titled Unity Reference Map.